Each SDK language has its own client name for Claude Models on Google Cloud (Anthropic managed), and you switch to it when migrating from the Google managed offering:

| Language | Google managed | Anthropic managed |
|---|---|---|
| C# | `AnthropicVertexClient` | `AnthropicGoogleCloudClient` |
| Go | `vertex.WithGoogleAuth()` | `googlecloud.NewClient()` |
| Java | `VertexBackend` | `GoogleCloudBackend` |
| PHP | `Anthropic\Vertex\Client` | `Anthropic\GoogleCloud\Client` |
| Ruby | `Anthropic::VertexClient` | `Anthropic::GoogleCloudClient` |
| Rust | `vertex::ClientBuilder` | `google_cloud::Client` |

A request sent with cURL needs three changes: the URL, the headers, and the body.